**Separate read tools and write tools on an MCP server**

Separating reads from changes means an MCP server gives Claude one tool for looking data up and a different tool for modifying it. A fictional room booking server does this with `find_available_rooms`, which only reads data, and `book_room`, which adds a booking. In chat, when Claude is in Manual mode, it asks the person to confirm before it uses a tool. With the two tools split, the person can choose to always allow `find_available_rooms` and still confirm every call to `book_room`.